A payroll developer at a logistics firm had the sample inputs her team used while rewriting an old batch program, along with the old program's saved outputs. She worried that re-checking the rewrite might disturb them.

The `/code-modernization:modernize-verify` command in Anthropic's Code Modernization plugin for Claude Code protects that material. In step 4, where it judges equivalence again, it defines the development cases as three things: the inputs, the legacy outputs and `cases.json`. Claude is told never to touch them.

The command also tells Claude to read any development generator or runner before running it. The reason it gives is that some of these scripts delete their own inputs or outputs. If her team's generator cleared its output folder on each start, running it unread could wipe the very legacy outputs that the new code is compared against.